**Cloudinary connector: asset tools**

Among the tools of the Cloudinary connector for Claude, six deal with assets themselves, meaning media such as images and videos. The Claude marketplace listing names them as `upload-asset`, `asset-public_id-rename`, `asset-update`, `get-asset-details`, `delete-asset` and `delete-derived-assets`. The rename tool's name mixes separators: `public_id` is written with an underscore, while hyphens join the remaining parts.